How does an agent learn what to fix after its first attempt at a target result falls short? In Claude Managed Agents (beta), a session with a defined outcome has its artifact checked against a rubric of criteria, and the agent receives a summary of the passing and failing ones to use on the next iteration. If nothing is lacking, the message instead confirms that the rubric is satisfied. This explanation is what the outcome's grader returns.